Reply drafts from a Claude Cowork message sweep are most useful when they sound like the user and can be edited and sent quickly. A long paragraph that the person would never write fails on both counts. To keep drafts for unread Slack, Teams and Gmail messages short, the prompt sets a cap on length, with wording like "keep each to three sentences or fewer".